Letting several session threads run tools at once in self-hosted Claude Managed Agents (beta) requires raising a limit that starts at 1, and it requires tools that tolerate concurrent calls. Even with a raised limit, one thread runs its calls one by one. Sessions with async tools are the exception: serialization there applies just to calls of the same built-in tool, and `write` plus `edit` count as a single tool. Python's `None`, TypeScript's `null` and Go's `-1` switch the limit off. The `EnvironmentWorker` option is `max_concurrent_calls` (TypeScript: `maxConcurrentCalls`; Go: `MaxConcurrentCalls`).

```python
worker = EnvironmentWorker(
    client,
    environment_id=environment_id,
    environment_key=environment_key,
    max_concurrent_calls=None,
)
```